**Q: New to multi-vendor setups. If a non-Claude model answers one turn, do I have to wipe Claude's thinking blocks before the next call?**

You can leave them in place. Put the turn from the other provider's model at the end of the conversation, expressed as `text` and `tool_use` content, and Claude's earlier thinking blocks stay valid.

Position matters on models with preserved thinking, such as Claude Opus 5.5 or Claude Sonnet 5.6. On these models each thinking block is tied to what came before it: `system`, `tools`, and every earlier message. Appending a turn changes nothing ahead of the existing blocks. Altering an earlier message makes the blocks after it fail the prefix check, and the request can get a 400 error.